Adding, archiving and permanently deleting a vault credential on the Claude API platform each produce a different activity in the Compliance API's `GET /v1/compliance/activities` feed. Vaults hold the credentials that agents need for external tools and are scoped to a workspace. Permanent deletion appears as `platform_vault_credential_deleted`, archiving appears as `platform_vault_credential_archived`, and a newly added credential appears as `platform_vault_credential_created`.